**Which OAuth client option is recommended for a Claude custom connector, and how much setup does it take?**

The recommended option is **Claude's OAuth client (CIMD)**, which some forms of the **Add custom connector** dialog label **Use Claude's published identity**. CIMD stands for Client ID Metadata Document. Anthropic hosts that document, and the Model Context Protocol (MCP) server you're connecting reads Claude's client details from it.

On your side there is nothing to set up. The one condition is that the server must support this method. If Claude has already selected an option under **OAuth client**, keep that selection unless the server's documentation tells you to use a different one.